A researcher who wants to verify a result from Claude can look at the code behind it. The analysis can also be downloaded as a Jupyter notebook, which the researcher explores in their own tools. Colleagues can be brought in by sharing the analysis or by writing up the results jointly. All of this is part of Claude Science, a beta feature of Claude on Pro, Max, Ultra, Team and Enterprise plans.